# Recovering an interrupted tool loop in the Claude Messages API

In a tool loop, Claude asks for a tool through a `tool_use` content block, your code runs that tool, and a `tool_result` block carries the outcome back. Four situations break this rhythm. Two show up in the response's `stop_reason` field, and two are found by your own code.

**Symptom: the response ends partway through tool use, with `stop_reason` set to `max_tokens`.**
Claude ran out of output room. Send the request again with a larger `max_tokens` value.

**Symptom: `stop_reason` is `pause_turn`.**
This value can appear when a request uses server tools, web search being one example. To continue, include the paused response in your next request exactly as it arrived, with no edits.

**Symptom: your tool raised an exception.**
Report the failure to Claude. Put the error text in a `tool_result` inside a `user` message and mark it with `"is_error": true`:

```json
{
  "role": "user",
  "content": [
    {
      "type": "tool_result",
      "tool_use_id": "toolu_01A09q90qw90lq917835lq9",
      "content": "ConnectionError: the weather service API is not available (HTTP 500)",
      "is_error": true
    }
  ]
}
```

The `tool_use_id` value is the `id` of the `tool_use` block being answered.

**Symptom: the call itself is malformed, for instance a required parameter is absent.**
The reply takes the same shape as above: a `tool_result` whose content says what is wrong, with `"is_error": true`. That gives Claude the chance to correct the call and try again.

The two stop reasons differ in remedy. A `max_tokens` cutoff calls for a retry with a changed parameter, while a `pause_turn` calls for a follow-up request that carries the paused response.